**Replaying Claude Fable 5.2 thinking blocks from another account**

*We store conversations, thinking blocks included, and sometimes resume them through a separate account. Is that fine with Claude Fable 5.2?*

The request will go through, but the reasoning may not. Thinking blocks from Claude Fable 5.2 and Claude Mythos 5.2 are account-bound, which means they function only in the account that generated them or in an account linked to that one.

If an unlinked account sends one of those blocks, the API removes it before it reaches the model. The call then succeeds as usual, so the model continues without that block and you get no error. To keep the blocks usable, resume conversations in the originating account or a linked one.